**Stream or history: which call comes first when a Go client rejoins a running Claude Managed Agents session?**

The stream comes first, the history second, and reading live events last. Opening the event stream doesn't oblige you to read it yet: it buffers while you page through the past events.

```go
// 1. Open the stream
stream := client.Beta.Sessions.Events.StreamEvents(ctx, session.ID, anthropic.BetaSessionEventStreamParams{})
defer stream.Close()

// 2. List past events while the stream buffers
seenEventIDs := map[string]struct{}{}
history := client.Beta.Sessions.Events.ListAutoPaging(ctx, session.ID, anthropic.BetaSessionEventListParams{})
for history.Next() {
    seenEventIDs[history.Current().ID] = struct{}{}
}
if err := history.Err(); err != nil {
    panic(err)
}

// 3. Tail live events
for stream.Next() {
    event := stream.Current()
    if _, seen := seenEventIDs[event.ID]; seen {
        continue
    }
    seenEventIDs[event.ID] = struct{}{}
    // handle event
}
```

Hold off on `stream.Next()` until the listing has finished, so that the IDs needed for skipping duplicates are already collected.